# Glossary for Compliance API developers

**Compliance API.** The set of endpoints under `/v1/compliance/*`. It covers the Activity Feed and, with a suitably scoped key, content and directory data.

**Activity Feed.** The record of who did what and when in an organization. While the Compliance API is off, activity goes unrecorded, with two exceptions: the event marking the disable itself, and Access Transparency events.

**Claude API key.** A secret beginning `sk-ant-api03-...`. It authenticates calls to Claude models on the Claude API and does not work against `/v1/compliance/*`.

**Compliance Access Key.** A secret beginning `sk-ant-api01-...`, created in claude.ai by the primary owner or an organization owner. This is the key type for full access: the Activity Feed plus chats, files, projects, sessions, users, organization metadata, and organization settings.

**Console Admin API key.** An Admin API key (prefix `sk-ant-admin01-...`) that an organization admin creates in Claude Console. It is the key type for Activity Feed access. It carries the `read:compliance_activities` scope only if the Compliance API was enabled for the organization at the moment the admin created it.

**`org_compliance_api_settings_updated`.** The activity type written to the Activity Feed whenever the Compliance API is turned off, or back on, in Claude Console. It shows who changed the setting and when, and it is recorded for a disable even though other activity stops being recorded.

**Platform credentials.** The way to authenticate Compliance API calls on Claude Platform on AWS and on Claude Models on Google Cloud (Anthropic managed). On those two platforms, the platform's credentials are used instead of a Compliance Access Key or an Admin API key.